Claude Fable 5.2 pricing moves in two directions relative to Claude Opus 5. All figures are USD per million tokens:

- Input: $8, up from $5
- Output: $40, up from $25
- Prompt cache reads: $0.20, down from $0.50

The cache read price is specific to each model, so the $0.20 figure for `claude-fable-5-2` should not be applied to `claude-opus-5`, and neither number is a platform-wide rate.